**Lab: find what the minimal Linked billing refresh function leaves out**

This Python function follows Anthropic's plain sample for renewing a customer's OAuth tokens in Linked billing (Claude Platform OAuth, beta). It calls `auth.claude.com` directly over HTTP, since no SDK covers that host.

```python
import os
from pathlib import Path

import httpx2  # comes with the Anthropic SDK


def refresh_tokens(refresh_token: str) -> dict:
    assertion_file = Path(os.environ["CLIENT_ASSERTION_FILE"])

    response = httpx2.post(
        "https://auth.claude.com/v1/oauth/token",
        json={
            "grant_type": "refresh_token",
            "refresh_token": refresh_token,
            "client_id": "clid_01ABcDeFgHiJkLmNoPqRsTuV",
            "client_assertion_type": "urn:ietf:params:oauth:client-assertion-type:jwt-bearer",
            "client_assertion": assertion_file.read_text().strip(),
        },
        timeout=10,
    )
    if not response.is_success:
        raise RuntimeError(f"Refresh failed: {response.status_code} {response.text}")
    return response.json()
```

**Task 1. Identify the client authentication.** It consists of `client_id` and the client assertion, a JWT from your identity provider for the app's **Expected audience**. The function loads that JWT from the file named in `CLIENT_ASSERTION_FILE`.

**Task 2. Describe the failure handling.** There is none beyond raising an error when `response.is_success` is false. The caller must decide what happens next, and a blind retry is unsafe: some retries after a failed refresh end the customer's connection, and some failures mean that every customer's refreshes should pause.

**Task 3. Decide whether to wrap the call in a generic retry helper.** Don't. A refresh token may be repeated just once, within 30 seconds, to recover a lost answer. A resend more than 30 seconds after first use ends the connection. Turn automatic retries off in the client and in any proxy.

**Task 4. Make it safe with three replicas.** Run refreshes from one service, one at a time per customer. Give the replicas a shared lock that spans reading the customer's stored tokens through storing the new ones.